**How do I trace a tool call in Claude Code telemetry back to the API response that asked for it?**

Use the `request_id` attribute on the `claude_code.tool_result` OpenTelemetry event, which requires Claude Code v2.1.310 or later. It holds the request ID of the API response that contained the tool call, or of the response that contained the Code Mode code that made the call. Join on that value to connect the tool call with that response's API events, such as `claude_code.api_request`.

Your query should allow for a missing value. The attribute is absent when the response had no request ID, and also when no API response contained the call or its code.